Telling whether Claude Enterprise adoption has reached every group or stalled in a few requires numbers broken down by group, since a high overall count can come from one enthusiastic team. Two methods produce that breakdown. An admin can join the spend CSV to the organization's group mapping, or can pull the figures by group from the Analytics API.